A job board extracts skills and salary ranges from postings into a fixed JSON shape using the Claude API. The code dates from late 2025, when the feature was experimental: it sends a beta header and puts the schema in a parameter named `output_format`. A new maintainer notices that newer examples look different.

The feature is structured outputs, and its parameter changed when it left beta on the Claude API on January 29, 2026 for Claude Sonnet 4.5, Claude Opus 4.5 and Claude Haiku 4.5. The `output_format` parameter moved to `output_config.format`, which is a `format` field inside `output_config`.

Existing beta users could keep using the beta header during a transition period, so the switch did not have to happen that day. To update the job board, the maintainer uses `output_config.format` in place of `output_format` and drops the beta header, which is no longer required.